**If I tick the Worktree option on an SSH session in Claude Desktop, what decides which folder it uses?**

In an SSH remote session, where the Claude Code engine runs on the remote host, the host's `WorktreeCreate` hook decides by default. When you start the session with **Worktree** turned on, Claude Desktop runs that hook, and the session then works in whatever folder the hook creates. A hook that fails means the session doesn't start.

This behavior needs Claude Desktop 18.57950.1 or later and a Linux host. There are also cases where Claude Desktop skips the hook, for example when it comes from the project's `.claude/settings.json` or when the inference provider is the Claude API.